**Taking a thread's work to a team channel**

Sometimes work that began in your own Slack channel belongs in a team channel, and inviting a teammate into yours is the wrong move. Claude Tag can open a fresh thread in the team's channel with your thread as background, and post a link back in yours. Both channels have to be public, and you and Claude both need to be in the destination channel. The command is `!fork`, followed by the channel name and an instruction:

```text
@Claude !fork #export-team <instruction>
```